A junior developer, Oliver, fixes a typo in his pull request's title and sees the security check finish far faster than before. In an earlier run's log he also spots a warning about restored files. He fears he has broken something.

Neither symptom of the Claude Security GitHub Action calls for a fix. A short run after a title or description edit needs nothing done if its summary links a review, because the run repeats that verdict. Oliver should open the job summary and confirm that the link is there.

The warning reads:

```
The session changed files that later steps trust, so they were restored: .git/config
```

Each scan shows it, and nothing needs to be done about it.